**Migration ledger: keep, remove, or look up**

Before moving code from the Claude API to Claude in Amazon Bedrock, list each capability the code touches and give it a verdict. This ledger applies to the `bedrock-mantle` endpoint, which accepts Messages API calls at `/anthropic/v1/messages`.

| The code uses | Verdict on `bedrock-mantle` |
| --- | --- |
| Prompt caching | Keep |
| Thinking | Keep |
| Citations | Keep |
| Structured outputs | Keep |
| Resumable Messages | Keep, noting that it is in beta |
| Files API | Remove |
| Images or documents given as URL sources | Remove |
| Agent Skills | Remove |
| MCP connector | Remove |
| Message Batches or Models endpoints | Remove |
| Admin, Compliance, or Usage and Cost endpoints | Remove |
| Claude Managed Agents | Assess separately |
| A feature named on neither the supported nor the unsupported list | Look up |

"Assess separately" means that the verdicts above say nothing about Claude Managed Agents. It is available on Amazon Bedrock, but it has its own endpoint, its own client and setup, and its own permission policy defaults. A "Remove" for the MCP connector or Agent Skills therefore describes `bedrock-mantle` only. What Managed Agents lacks on Bedrock is a different list that has to be read on its own.

"Look up" is a short procedure. Open the Features overview, go to the feature's page, and read its Availability section. Search for "Amazon Bedrock", because that is the label the section gives this endpoint.